**We have a lot of employees on Claude Enterprise. Do I really have to configure each person one at a time?**

No. Claude Enterprise has role-based access controls (RBAC), which let you put users into groups and then manage each group as a unit. For a group, you can govern access to Claude surfaces such as chat, Claude Code, and Cowork, along with its consumption budget. In larger organizations this is the most scalable way to govern usage.

Groups can be created by hand or synced from your identity provider. One condition matters for access: it is granted by the custom roles you assign to each group, and it only takes effect for members whose organization role is set to Custom.